**`load_tokens(connection_id)` and the other parts you adapt**

`load_tokens(connection_id)` returns a connection's newest tokens from your secret store, and `save_tokens(connection_id, tokens)` writes them back. You implement both when using Anthropic's Python refresh sample for Linked billing (Claude Platform OAuth, beta). Two more lines need attention. The write loop catches `OSError`, which you replace with your store's error type. The locks below are `threading.Lock` objects that protect one process only, so a deployment with replicas needs a lock that every replica shares.

```python
connection_locks: defaultdict[str, threading.Lock] = defaultdict(threading.Lock)

except OSError:  # your secret store's error type
```